**Languages in Claude's live translation**

*Which languages does it handle, and how does it decide which one is mine?*

Live translation, Claude's feature for in-person conversations over one shared phone, supports the same languages as voice mode in the Claude apps. If voice mode supports a language, live translation does too.

Your own language starts as the one you've set for voice mode. That is only the starting value. After you ask Claude to translate, a card appears with both languages, and you can tap either of them to change it before you tap "Start." Live translation is in beta on Pro, Max, and Ultra plans, in Claude for iOS (iPhone only) and Claude for Android.